**Keeping a tool loop alive when arguments are missing**

A turn that is cut off partway through a tool call can leave Claude's arguments incomplete, such as a zoom request lacking one of its coordinates. The Claude Cookbook's hand-written Python loop for the Messages API avoids crashing on such input by telling the model what went wrong. It builds this text block and sends it as the content of the tool result, giving the model room to fix the call:

```python
result = [{"type": "text", "text": f"Error: invalid zoom arguments ({e})"}]
```

Here `e` is the `TypeError` caught around the call to `handle_zoom`, the notebook's crop-and-magnify handler.